**`end_turn` alone, or zero open runs alone: which is the finish line?**

*Python client, Claude Managed Agents beta with dynamic workflows.*

Neither is enough by itself. You need a `session.status_idle` whose `stop_reason` is `end_turn` at a moment when no workflow run is open, and the first idle meeting both conditions marks the work as done.

```python
def is_done(event, open_runs):
    return (
        event.type == "session.status_idle"
        and event.stop_reason.type == "end_turn"
        and not open_runs
    )
```

Here `open_runs` holds run IDs added at `workflow_run.created` and removed at `workflow_run.status_ended`. A run paused by your interrupt remains in that set, because it is still open. The helper leaves out one exception that you must track yourself: if a run ended since the last idle that counted, an idle caused by your own request, such as an interrupt, doesn't count.